# Briefing for district leaders: Claude for Teachers as an Enterprise offering

**The offer.** Since August 28, 2026, U.S. K-12 schools and districts have been able to obtain Anthropic's Claude for Teachers as a free Enterprise offering. For qualifying organizations, the free period runs through July 30, 2028.

**Structure.** A district that enrolls brings its educators and staff into a single organization that is managed centrally, and one set of K-12 Terms covers them. The enterprise features Anthropic names include domain claiming, role-based access controls, and single sign-on.

**Cost exposure.** Usage limits are the same as those on individual Claude for Teachers accounts, and usage within them costs nothing. Overage billing is switched off by default. It is turned on only when administrators opt in, so that choice rests with the school or district.

**Anthropic's stated purpose.** The company describes Claude for Teachers as one part of its broader efforts in education, whose focus it gives as supporting teachers and improving learning outcomes for students. It also publishes teaching skills as public goods for developers who build for teachers, and it does so through its Beneficial Deployments mission.

**Evaluation.** In the August 28, 2026 announcement, Anthropic said it would pilot an evaluation of Claude for Teachers that fall. The named site was the Detroit Public Schools Community District. Anthropic said it would work closely with teachers there to study the impact on two things, educator wellbeing and educator practice. The announcement described the pilot as a plan and reported no results.